# Worked example: classifying string enum schemas in an MCP client

A Model Context Protocol (MCP) client that supports elicitation receives schemas describing choices and displays them to the user. Under SEP-1330 (created 2025-08-11; Final and historical, with the current specification authoritative) an enum schema belongs to this union:

```typescript
export type EnumSchema =
  SingleSelectEnumSchema | MultiSelectEnumSchema | LegacyEnumSchema;
```

The multi-select member is itself `UntitledMultiSelectEnumSchema | TitledMultiSelectEnumSchema`, and both of those have `type: "array"`. A schema with `type: "string"` is therefore single-select or legacy. Three such schemas arrive.

**Schema A**

```json
{"type": "string", "title": "Color Selection", "description": "Choose your favorite color", "enum": ["Red", "Green", "Blue"], "default": "Green"}
```

There is an `enum` list and no per-value display names, so the strings themselves are shown. This is the single-select without titles, which the proposal did not change. Its default is `"Green"`.

**Schema B**

```json
{"type": "string", "enum": ["#FF0000", "#00FF00", "#0000FF"], "enumNames": ["Red", "Green", "Blue"], "default": "#00FF00"}
```

The `enumNames` array marks it as the legacy single-select with titles. Values sit in `enum`, and the non-standard `enumNames` array supplies their display names, so `#00FF00` is shown as Green.

**Schema C**

```json
{"type": "string", "oneOf": [{"const": "#FF0000", "title": "Red"}, {"const": "#00FF00", "title": "Green"}, {"const": "#0000FF", "title": "Blue"}], "default": "#00FF00"}
```

Here `oneOf` has replaced both `enum` and `enumNames`. This is the standards-compliant single-select with titles: the label comes from `title`, the value from `const`, and `default` refers to a `const`.

Schemas B and C offer the same three labelled colors with the same default. Schema A shows the same words, but its values are the words themselves and not hex codes.